**Simulating many developers in a gateway load test**

A load test of a Claude apps gateway can look like traffic from many developers by labeling requests with different numbers. Every distinct number, a whole number no longer than seven digits, is counted as its own developer, while email and groups are taken from whoever's token accompanied the request. This works while `load_test_mode` is enabled in `gateway.yaml` (Claude Code v2.1.282 or later), a mode never meant for a gateway that developers use. The number goes in the `x-load-test-user` header.